Live Infor M3 data, with no change made until an explicit yes is given: these are the two operating terms that the Claude marketplace listing states for a plugin serving buyers, production planners and customer service reps. The listing's wording is "all on live M3 data with every change behind an explicit yes," and the plugin it describes is Infor Industry AI for Claude.